The word-count portion of the initiating-coverage skill's quality checklist, in Anthropic's anthropics/financial-services repository, sets a target for each part of an initiation report. Two are marked critical: Projection Assumptions at 2,000-3,000 words and Scenario Analysis at 1,500-2,000 words. Investment Thesis, Company Description, Growth Drivers and Valuation Methodology each run 800-1,200 words. Financial Analysis is 1,200-1,800, Management Bios 1,000-1,400 (300-400 per executive for 3-4 executives), Products & Services 700-1,000 and Risk Assessment 600-900.